**Q: Every round of tuning my Claude agent against its eval, I end up adding another paragraph to the instructions. Is more wording the only kind of change I can try?**

No. Changes proposed during an eval hill-climb (edit, re-run the fixed eval, compare) don't have to be prose. Three other forms are available: a concrete helper script, a code snippet and a worked example.

The test is which form would guide the model better. If a worked example would show the expected behavior more clearly than another paragraph describing it, write the example instead of the paragraph. The same holds for a snippet or a script. The `/claude-api hillclimb` workflow picks the form freely unless you object, within the scope and off-limits list that you agreed on.